On-demand compaction (Claude API beta, header `compact-2026-09-04`) has the API itself write the summary of older messages. That authorship matters on models with preserved thinking, such as Claude Fable 5.1: their prefix check, which compares returned thinking blocks with the originating conversation, accepts a summary from the API but not one from your code. Thinking in the turns kept afterward stays valid provided every compaction since that thinking was produced ran on a model with preserved thinking, the kept turns follow the summarized messages directly and unchanged, and `system` and `tools` stay the same.